Before you plan on sending a connector for review from the Claude Console, check your organization's data settings. Sign-up from your connector (part of the Signing in with Claude beta) stays off for a listing until you ask Anthropic to turn it on, and some organizations can't use the Console to submit their connectors. They turn to Anthropic support instead. Your organization is in that group if it uses a customer-managed encryption key.